**Does my environment's host allowlist cover web search and web fetch too?**

*I always assumed `allowed_hosts` had nothing to do with the built-in web tools in Claude Managed Agents. A teammate disagrees. Who's right?*

Your teammate is right in one case: `limited` networking. When an environment in Claude Managed Agents (beta) uses `limited` networking, its `allowed_hosts` list also applies to the `web_search` and `web_fetch` tools.

Two other setups behave differently. An environment with `unrestricted` networking places no limit on those two tools, and a self-hosted environment (`type: "self_hosted"`) doesn't limit them either. So check how the environment is configured first: `allowed_hosts` reaches `web_search` and `web_fetch` only under `limited` networking.